Claude Sonnet 5.6 can skip thinking and return an incorrect result on a question that wants nothing but a calculation's outcome ("Number only") when an operator instruction comes directly after that question. The remedy in the Claude API is to move the instruction's text into the user message, ahead of the question. The trigger is a mid-conversation system message, a `role: "system"` entry in `messages[]`, sitting in that position.